**Welcome note for a new Claude Console admin**

Hi Dana,

You now hold the Organization Admin role in our Claude Console, and that role is the prerequisite for setting up Enterprise Frontier Safeguards (EFS), a beta offering on Claude Platform. Here is how to tell where an organization stands and what to click.

Start at the Programs page, platform.claude.com/settings/programs. If **Enterprise Frontier Safeguards** appears with a **Configure** button, the organization already has access. The Anthropic account team can also grant an organization access directly, and in that case there are no terms left for you to accept.

If the card offers **Accept terms**, clicking it is how you get access for the organization. When that button isn't on the Programs page, sign in to the Verification Portal at portal.anthropic.com, pick the organization and click **Accept terms** there.

The portal's EFS card may show something else, because only eligible organizations can get EFS and an organization that Anthropic hasn't approved has to apply first. **Apply** tells you that the application still needs to be made. **View** tells you that our company has already applied, so the next step is to wait for the decision.

Acceptance also extends what your role can do: an Organization Admin becomes able to turn off Anthropic Human Review. It has organization-wide effects as well, such as turning on the Compliance API, so talk to the rest of the platform team before you click.

Marcus